Ingrid, a materials engineer, is trying Claude on fatigue-test data for the first time. She is curious about how it works and wants a say before it reaches for a tool it has not used yet or visits an unfamiliar website. So far she has been ending each message with "check with me first."

Claude Science, the plugins and interactive viewers that support data analysis in Claude, has a setting that covers this. The permission setting in the message box controls how independently Claude works, and its **Manual** option makes Claude ask before using new tools or opening new sites. Ingrid selects Manual, and it holds for the entire conversation. The alternative, **Auto**, has Claude continue without asking about each step, with automated safety checks before most actions.